**When your organization blocks an MCP server in Claude Code**

An organization's block on an MCP (Model Context Protocol) server can look two ways in Claude Code. If an allowlist, a denylist, or some other restriction in managed MCP configuration blocks it, the server simply doesn't show up in `claude mcp list` or `claude mcp get`. Otherwise, a server refused by one of the organization's policies is visible with the status `✘ Blocked by enterprise managed policy`. To learn which policy is blocking the server, ask your administrator.